Three editors at a trade magazine are preparing a special issue. One of them, Tomas, does the research with an AI assistant in a private chat. The other two keep messaging him to ask how far along it is and whether he can add their questions, which has made him a relay.

Claude Tag was built for this kind of collaboration. On a Team or Enterprise account, the editors add Claude to their channel in a team workspace like Slack. Anyone in that channel can then build on an existing request or give Claude something new to tackle. If Tomas asks for background on five companies, a colleague can extend the request with a sixth without going through him. Claude breaks tasks down into steps, so all three editors can see its progress as it works.